**Ask before you spend the sprint**

Kwame, an analyst at a marketing agency on Claude's Team plan, plans to build a hosted connection so colleagues can pull campaign numbers while chatting in the Claude app. He is a regular member of the organization and expects to share it himself once it's finished.

What he's planning is a remote MCP (Model Context Protocol) server, a server hosted on the internet that gives Claude tools for a system. On Claude's Team and Enterprise plans, an Owner of the organization adds a remote MCP server for everyone in it. Members can use the server in the Claude app only after an Owner has added it.

Kwame should therefore check with an Owner before he builds anything, and have the Owner add the server when it's ready.